Only **Owner**, **Primary owner**, and custom roles with **Owner access** reach the Security posture page in a claude.ai organization whose custom roles lack a **Security posture** row on their **Admin permissions** tab. Each of those roles can also turn the page off and on, so view-only or attest-without-switch access cannot be granted there. This is the situation for organizations on a HIPAA-ready Enterprise plan, where the row is not available.